Sunita is logging a due date for an unusual motion in a court she has never appeared in. She is not sure the court's local rules match what she assumed and wonders whether the tracker would object if she got it wrong.

The /deadlines skill in the legal-clinic plugin (anthropics/claude-for-legal) says plainly that it does not override local rules. If a student logs a due date that contradicts them, the skill doesn't catch it. It gives this limit as a reason to calendar any non-routine deadline with a marker:

```
[VERIFY: confirm against local rule]
```

Sunita's motion is non-routine, so she calendars the deadline with that marker, which records that the date still has to be confirmed against the court's local rule.